The [content] tag in the Office agents span schema marks attributes that carry user-generated data, such as `user.message` (the prompt) and `document.url` (the open document's URL). Together these attributes form the audit payload delivered to a custom OpenTelemetry collector, an export available to Claude Enterprise organizations and to Amazon Bedrock, Google Vertex AI and gateway deployments. They sit inside a parent/child tree produced for each user turn, and that tree contains up to five span types.